Checking the treatment status of a case and finding the cases that cite it are two research tasks that the Descrybe Legal Engine listing in the Claude marketplace attributes to its connector. Claude reaches them through the Descrybe Connector, which is aimed at U.S. primary law and counts `check_case_status` and `find_cases_that_cite` among its 13 listed tools.